# House rules for code that builds Claude API requests

These rules suit a codebase with long, cached Claude conversations. The prompt cache stores a request prefix so that later requests can read it; an invalidated part has to be written again at a higher price.

**Rule 1: History is append-only.** A turn that has been sent is replayed unchanged on every later request, even when the status line inside it is out of date. Fresh per-request text goes only at the end of the newest user turn, after the final cache breakpoint (the last point marked for caching).

**Rule 2: Treat these as cache-invalidating changes.**

- An edit to the system prompt
- An edit to a tool definition
- A different `effort` value at the top level
- A different thinking configuration
- A different `speed` setting
- A different structured outputs format, which invalidates the cache for that conversation

**Rule 3: Hold unavoidable invalidations until just after a compaction.** Compaction stops a long loop from carrying its entire history forward. The request that triggers it is the wrong moment, because it still holds the full conversation and writes all of it again. Anthropic measured issue-triage sessions on an earlier model that went from low to default effort and gained one tool. A session cost $0.95 USD with the changes made mid-session, $0.92 USD on the triggering request, and $0.75 USD on the request after it. Accuracy stayed within run-to-run noise.

*Exception:* that model does not run the prefix check. Models that run it can return a 400 error for system prompt or `tools` edits even at this break, so those changes travel in `messages` where the platform supports it.

**Rule 4: Verify.** After any such change, confirm that cache reads have not dropped. If they have, cache diagnostics shows where the prefix diverged.